**Why a Free account has Claude Design but not design systems**

A freelance illustrator named Mateo uses Claude Design on the Free plan. His studio partner, who pays for Max, mentions a feature that Mateo can't use on his own account, and he wonders whether something is broken.

Nothing is broken. The feature his partner means is design systems, and it has a narrower plan list than Claude Design itself. Design systems are available in beta on Pro, Max, Ultra, Team, and Enterprise plans. Free isn't among them, even though Claude Design, Claude Docs, and Claude Slides are available on Free as well as on those five paid plans.

To try design systems, Mateo needs to be on Pro, Max, Ultra, Team, or Enterprise, and he should keep in mind that the feature is in beta on each of those plans.